**I'm new to Vasara and some of the judgments I work with run very long. Does the plugin have tools for searching inside a single case or document?**

It has three. Vasara, the Claude plugin for searching Lithuanian and EU case law and legislation, lists these tools for searching chunks, meaning portions of text, within one court case or document:

- `search-chunks-from-court-case-by-number`
- `search-chunks-from-document-by-id`
- `search-chunks-from-document-by-title`

As the names indicate, they differ in how the target is identified: a court case by its number, or a document by either its ID or its title. They correspond to the plugin's stated ability to pull specific passages from long documents.